The `ids` and `metadata` lists label each paper chunk stored in Pinecone in the Claude Cookbook tutorial "Claude RAG agents with LangChain v1" (March 14, 2024, Python). An ID joins the record's `doi` and `chunk-id` with a hyphen, which makes it unique per chunk. The metadata carries three fields: `text`, `source` and `title`. The agent's search tool later reads `text` back as the retrieved content.

```python
# batch is a slice of the pandas dataframe of chunks
ids = [f"{x['doi']}-{x['chunk-id']}" for i, x in batch.iterrows()]
metadata = [
    {"text": x["chunk"], "source": x["source"], "title": x["title"]}
    for i, x in batch.iterrows()
]
```